A systems administrator at a publishing house has entered AWS credentials in the in-app configuration window of Claude Desktop on 3P (the third-party inference deployment) and now needs to tell the app which Claude model the editors will use on Amazon Bedrock. He isn't sure which form of the name to type.

The place for it is **Models**, where he adds a **Model list** entry. Its value is the Amazon Bedrock inference-profile ID, for example:

```text
us.anthropic.claude-sonnet-5
```

Whether he needs an entry depends on the credential. With a bearer token (an Amazon Bedrock API key) or a credential helper (an executable that prints a Bedrock bearer token at runtime), the model list is optional. His company uses in-app AWS sign-in, which is neither of those two, so he adds the entry before he exports the configuration.